In Claude for Manufacturing's `custom-connector` skill, how fresh the data is depends on the tier of the seven-tier access ladder that the connection uses. At Tiers 1 to 3 (vendor MCP, community MCP and a scoped API wrapper) the data is live and nothing is scheduled. A stated cadence applies only at Tiers 4 to 7. The skill gives Claude a warning that follows from this: "Never promise a nightly sync a live connector does not do."